Anthropic's Digital Marketing team built web development workflows that increased team productivity by 5x year-over-year. The figure is Anthropic's own, given in its January 26, 2026 article on how marketers at the company build with Claude. Digital Marketing was named there among several teams in the marketing organization, beyond growth marketer Austin Lau, that were finding similar results.